**Q: Our Claude Code runner start script keeps exiting with `Resource temporarily unavailable`. I added `--log-file`, thinking that would move the output elsewhere, and nothing improved. What's the right fix?**

`--log-file` only mirrors the log; the runner keeps writing to the stdout and stderr it shares with your script. Use a shell redirect to a file that your script's user can create, placed ahead of any `&` that backgrounds the runner or orchestrator. Replace `<writable-dir>` with a writable directory:

```bash
claude self-hosted-runner --environment-secret-file /etc/claude/environment-secret --base-dir '<writable-dir>' >> "$HOME/claude-runner.log" 2>&1
```

The runner's stdout and stderr, startup errors included, then go to that file, while your script's output goes where it did before. Keep your `--log-file` too, because the redirect doesn't change what it receives. Self-hosted environments are in public beta on Team and Enterprise plans.